**Reading a report code by its position**

The set of report codes from marketplace validation (`validate_repository` and `validate_archive` in the Claude Enterprise Plugins API) is open, and new ones might be added. A code's location gives its meaning even when the string is unfamiliar:

| Location | Meaning |
| --- | --- |
| `manifest_error_code` | The content could not be validated. |
| A `plugin_errors` entry | A synchronization would skip the plugin. |
| A warning | Validation found no reason to skip the plugin. |